Two leftovers remain on a radio station's upgrade list. The segment-intro writer already requires the newer Claude client but its calls were never reviewed. The playlist-blurb tool lists no Claude package anywhere; it gets one because another library pulls it in.

Each is a special case of the 0.x to 1.x upgrade of `anthropic`, the Python SDK for the Claude API. The segment-intro writer is already on 1.x, so the dependency bump is skipped and the job shrinks to a call-site cleanup: finding and fixing the code that still uses what 1.x removed.

The playlist-blurb tool receives `anthropic` transitively, and nothing in scope declares it. The same would hold for a bare scripts directory. No manifest should be invented for it. The developer upgrades the code and puts the install command in the upgrade report, so the package is installed by command.